**Asking for more input in the middle of an MCP tool call**

Sometimes a Model Context Protocol (MCP) server cannot finish a `tools/call` without more information. Version 2026-07-28 lets it (MAY) reply with `"resultType": "input_required"`, a `requestState` string as in the specification's example, and `inputRequests`, an object keyed by name:

```json
{
  "github_login": {
    "method": "elicitation/create",
    "params": {
      "mode": "form",
      "message": "Please provide your GitHub username",
      "requestedSchema": {
        "type": "object",
        "properties": { "name": { "type": "string" } },
        "required": ["name"]
      }
    }
  }
}
```

The exchange uses the multi round-trip requests mechanism, and the result type is named `InputRequiredResult`.